**Q: My Claude Agent SDK run stopped on its budget with `error_max_budget_usd`, but the tokens in `usage` look too low to have reached the limit. What's missing?**

The response that crossed the budget is missing. On a result message with the subtype `error_max_budget_usd`, the `usage` field omits that response, so it reports less than the call actually spent. Two other fields on the same result do include it: `total_cost_usd`, the running cost estimate, and `modelUsage` (`model_usage` in the Python SDK), the per-model breakdown of tokens and cost. Read either of those when you record a budget-stopped run. Keep in mind that the dollar figures are estimates computed on the client, not authoritative billing data.